Excel, Word, PowerPoint, and Outlook are the four Microsoft 365 add-ins that Anthropic named on August 26, 2026 as having compliance coverage in beta. Claude Science was listed with them at the same beta stage rather than as generally available. That status, given in Anthropic's update of that date, referred to coverage by Claude's Compliance API, the interface that security and compliance teams use to see how Claude is used across their organization.